A developer at a commercial laundry service began writing a `while` loop to page through all the tool sets that admins have defined for Claude in Slack, plus a sort to put recent ones on top.

Neither piece is needed. The tool sets are Claude Tag Bundles, named sets of access, and the Python SDK lists them newest first. A `for` loop over the result fetches further pages automatically:

```python
import anthropic

client = anthropic.Anthropic()

bundles = client.beta.organization.claude_tag.bundles.list()

for bundle in bundles:
    print(f"{bundle.id}: {bundle.display_name}")
```

Underneath, the raw response is a paginated list that holds the Bundles in `data` beside a `next_page` field:

```json
{
  "data": [
    {
      "type": "bundle",
      "id": "capp_011CZkZjLP1cWxj5EtMmdgbq",
      "display_name": "Support tools",
      "description": "Issue tracker and the support runbooks repository.",
      "instructions": "Check the support runbooks before you answer a customer question.",
      "created_at": "2026-09-12T08:15:30Z",
      "updated_at": "2026-09-30T13:02:47Z"
    }
  ],
  "next_page": null
}
```

The Enterprise Admin API key in `ANTHROPIC_API_KEY` needs `read:claude_tag`. The Claude Tag API is in beta for Claude Enterprise organizations only.